**Decision guide: does "Claude Code in an Hour: A Developer's Intro" fit you?**

Anthropic offers this hands-on webinar on demand. The questions below compare your situation with its stated audience and topics.

**Are you at home in a terminal, and have you written some code?** The session assumes both. It was designed for developers with terminal comfort and some coding experience.

**Have you used Claude Code before?** The webinar is aimed at newcomers to Claude Code. One of its topics is getting the tool installed and running in minutes, along with how to give it the right context from day one.

**Do you lack a background in AI?** That is no obstacle, because Anthropic states that no AI expertise is required.

**Do you have something to work on?** Attendees are asked to bring a codebase they care about, so choose one before you start watching.

**Do you want a setup that lasts and knows your project?** The webinar names three things that help a developer build a persistent, project-aware setup from day one: CLAUDE.md, smart prompting and structured workflows.

**Are you wondering how your routine might change?** The session covers how Claude Code went from autocomplete to autonomous agent, and what that shift means for a developer's daily workflow.

A developer who can work in a terminal, has some coding experience, is new to Claude Code and has a codebase in mind matches the audience that Anthropic describes.